Linked workspaces on Claude Platform are each tied to the user profile of a single customer. When a platform brings Enterprise Frontier Safeguards (EFS) to such a workspace and the customer uses a key, a strict ordering rule applies: send nothing through the workspace until the key is attached. A test request is no exception to that rule.